**`default_installation_preference`**

`default_installation_preference` is the body parameter of the Claude API's Update Plugin Marketplace endpoint (`POST /v1/organizations/plugin_marketplaces/{marketplace_id}`). Its type is `PluginInstallationPreference`, and it holds one of four values: `required`, `auto_install`, `available` or `not_available`. The value becomes the organization-wide installation setting for each Plugin in the marketplace that has none of its own. After it has been set, it can be changed but never removed. The endpoint is limited to Claude Enterprise organizations without HIPAA readiness enabled; Claude Platform (Claude Console) organizations cannot call it.

```json
{
  "default_installation_preference": "available"
}
```